"Turn a meeting into tickets" is a Claude Code prompt library entry that converts a notes file into action items and then into issues. It has a prerequisite: your issue tracker must be added as a claude.ai connector or as an MCP server. With that in place, send:

```text
read @meeting-notes.md and write up the action items, then create a ticket in our issue tracker for each one, with acceptance criteria
```

Use your own notes file in place of `meeting-notes.md`.